**Canonical tool names in Claude Code rules**

A canonical name is the name that Claude Code permission rules and hook matchers use for a tool, and it can differ from the label displayed in the transcript and permission dialog. `TaskStop` is an example: the transcript labels that tool `Stop Task`. Rules and hook matchers don't match labels, so a rule written as `Stop Task` doesn't match. For deny and ask rules, a startup warning reports this.